Suppose an organization keeps custom skills in its library and a developer wants a new agent to have one of them, or one of Anthropic's skills. With Claude Managed Agents (beta), either kind can be attached visually during configuration. The developer does this in the Claude Console agent builder, under the field named Skills.